An employee who publishes a company's Model Context Protocol (MCP) server to registry.modelcontextprotocol.io on the company's behalf is committing the company to the service's terms. By doing so, the employee warrants having the authority to bind it, and the word "you" throughout the terms refers to the company from then on. The same holds for any entity on whose behalf a person acts. The rule is called Entity Use, and it appears among the provisions for all users in the Terms of Service of the official MCP Registry (in preview).